# How to Set Up the Hello World Zoom App Project

The Zoom plugin is a partner-built Claude plugin in the anthropics/knowledge-work-plugins GitHub repository. Its zoom-apps-sdk skill includes an example titled "Quick Start - Hello World Zoom App", a complete working Zoom App made of an Express backend in `server.js` and a Zoom Apps SDK frontend in `public/index.html`. These steps prepare the project before any route or page is written.

**1. Gather the prerequisites.** The example needs three things: Node.js 18+, an ngrok account, and a Zoom Marketplace app whose type is "Zoom App". The free ngrok tier works.

**2. Create `package.json`.** It lists four dependencies and two npm scripts. The `start` script runs the server with Node, and the `dev` script runs it with nodemon.

```json
{
  "name": "zoom-app-hello-world",
  "version": "1.0.0",
  "scripts": {
    "start": "node server.js",
    "dev": "nodemon server.js"
  },
  "dependencies": {
    "express": "^4.18.0",
    "cookie-session": "^2.0.0",
    "axios": "^1.6.0",
    "dotenv": "^16.0.0"
  }
}
```

**3. Create `.env`.** Four variables configure the server. The first two hold the app's client ID and client secret. The redirect URI is an ngrok HTTPS address that ends in `/auth`, the path of the OAuth callback route. The session secret is a string that you generate at random.

```ini
ZOOM_APP_CLIENT_ID=your_client_id
ZOOM_APP_CLIENT_SECRET=your_client_secret
ZOOM_APP_REDIRECT_URI=https://xxxxx.ngrok.io/auth
SESSION_SECRET=generate_a_random_string_here
```

**4. Note the port.** The server uses the `PORT` environment variable when it is set and port 3000 otherwise, so the ngrok tunnel in the example points at 3000 with `ngrok http 3000`.

```javascript
const PORT = process.env.PORT || 3000;
app.listen(PORT, () => console.log(`Server running on port ${PORT}`));
```